**Code review: the `pdf-processing` Agent Skill**

These comments cover a change to an Agent Skill, a directory whose required `SKILL.md` file holds frontmatter and instructions for an agent.

**1. Length of `SKILL.md`.** The file has grown to about 700 lines, and most of the new text is detailed technical material. The Agent Skills specification advises keeping the main `SKILL.md` under 500 lines. Please move the detailed reference material to a separate file such as `references/REFERENCE.md`.

**2. Paths.** Two instructions point to files by absolute paths on the author's machine. References to other files in a skill use relative paths from the skill root, which is the directory that contains `SKILL.md`. Write them like this:

```markdown
See [the reference guide](references/REFERENCE.md) for details.

Run the extraction script:
scripts/extract.py
```

**3. Chained references.** To reach the form layouts, an agent currently goes from `SKILL.md` to a first file, then to a second, and only then to `references/FORMS.md`. File references should stay one level deep from `SKILL.md`, and deeply nested chains should be avoided. Link `references/FORMS.md` directly from `SKILL.md`.

**4. Quality of `scripts/extract.py`.** Three expectations apply to code in `scripts/`, and the script misses each of them:

- It imports a third-party package that is mentioned nowhere. A script should be self-contained or clearly document its dependencies.
- It exits without explanation when the input file is missing. A script should include helpful error messages.
- It crashes on an empty document. A script should handle edge cases gracefully.

Requesting changes on all four points.